A plugin author named Tomás ships an MCP server for Claude Code together with a script that produces login headers. A teammate keeps a similar script in her repository and declares her own server in the project's `.mcp.json`. Both want to know where a relative path to the script will point.

Each of them is configuring `headersHelper`, the command Claude Code runs when connecting to an MCP server in order to generate request headers. Its working directory depends on where the server is declared. For a server that a plugin provides, Claude Code runs the helper in the plugin's root directory, so Tomás writes his path relative to that root. For a server in a project `.mcp.json`, or one at local scope, the helper runs in the project directory the server is declared in, so his teammate writes her path relative to that directory.